Inheriting an older test set for a Claude-powered feature means checking it before relying on it. The cases, the runner that executes the app, and the grader that scores outputs all get audited. Two matters are asked of the app's owner instead of being guessed: do the inputs remain representative of real traffic, and did a person write the expected outputs, did a person verify them, or did a model (which one) generate them? Together these checks form the audit of existing cases in `/claude-api build-eval`.